`Metric.better` tells the hillclimb renderer which direction counts as improvement for a grading criterion, and the colouring of deltas in `report.html` follows from it. The hillclimb/v2 `state.json` schema allows two values, `"higher"` and `"lower"`. Omitting the field is the same as writing `"higher"`.

```ts
better?: "higher" | "lower"
```